**Same command, works for me, not for my teammate**

*I attach to our Claude Managed Agents sessions with `ant beta:sessions connect` every day. My colleague set up the `ant` CLI on her laptop much earlier and can't use it. We're in the same workspace. What should we check first?*

Compare your CLI versions. `ant beta:sessions connect`, the command that attaches a terminal to an existing session and follows its transcript live, requires version 1.32.0 or later of the `ant` CLI. An installation older than 1.32.0 doesn't meet that requirement. If hers is below that number, she should update the CLI, make sure she is authenticated, and run the command again with the ID of a session in your workspace.